**`client.Beta.Environments.Work` in the Anthropic Go SDK**

`client.Beta.Environments.Work` groups the Anthropic Go SDK's beta methods for an environment's self-hosted work. It has eight: `Get`, `Update`, `List`, `Ack`, `Heartbeat`, `Poll`, `Stats` and `Stop`. The string argument after `ctx` is not the same for all of them. `List`, `Poll` and `Stats` take `environmentID`. `Get`, `Update`, `Ack`, `Heartbeat` and `Stop` take `workID`, although their URL paths contain {environment_id} as well.

```go
client.Beta.Environments.Work.List(ctx context.Context, environmentID string, params anthropic.BetaEnvironmentWorkListParams) (*pagination.PageCursor[anthropic.BetaSelfHostedWork], error)
client.Beta.Environments.Work.Stop(ctx context.Context, workID string, params anthropic.BetaEnvironmentWorkStopParams) (*anthropic.BetaSelfHostedWork, error)
```